**Spell checking prompts in Claude Code**

*Question:* I'm new to Claude Code and I typo constantly. Does it have a spell checker for what I type?

*Answer:* It can underline misspelled words in the prompt input while you type, through the `spellcheck` setting. The checking is done by a program you install yourself: aspell, hunspell, or ispell. Only the text in the input box gets checked. The setting is unset out of the box, which means spell checking is off. After installing a checker, add this to your user settings in `~/.claude/settings.json` (the key has user or managed scope):

```json
{
  "spellcheck": { "enabled": true, "language": "en_GB" }
}
```

The `language` value is passed to the checker as its dictionary name.